`max_tokens: 1` is the older workaround for pre-warming the Claude API prompt cache, and `max_tokens: 0` replaces it. The old form produced a single-token reply that the caller had to throw away. The zero form returns `content: []` with `stop_reason: "max_tokens"` and bills no output tokens, though the normal cache-write charge on `cache_creation_input_tokens` still applies. It also makes the request's intent unambiguous. Code being migrated must avoid the options that `max_tokens: 0` rejects, such as `stream: true`.